A privileged header does not protect a memo pasted into a public channel or a company-wide list, or sent to a counterparty, opposing counsel, a vendor or, for work product, a client. That is the position of a skill in Anthropic's claude-for-legal repository, which treats those destinations as waiving the protection. When a user names one that appears to fall outside the privilege circle, the instruction to Claude is to raise it and offer three choices: a legal-only privileged version, a sanitized one for the wider audience, or the pair. This is the destination check of the product-legal plugin's launch-review skill.